# Comparison: environment variables from Claude Code 2.1.319

Several variables added or changed in Claude Code 2.1.319 differ in where they apply and what they control. Auto mode, which the first two rows concern, can check tool calls on the server or with a built-in classifier.

| Variable | Applies to | Effect |
|---|---|---|
| `CLAUDE_CODE_AUTO_MODE_SERVER=0` | Auto mode with telemetry or feature flags off, LLM gateways included | Keeps the built-in classifier in use |
| `CLAUDE_CODE_AUTO_MODE_SERVER=1` | Auto mode behind an LLM gateway | Turns on the server-side check even with `CLAUDE_CODE_DISABLE_EXPERIMENTAL_BETAS` set |
| `CLAUDE_CODE_DISABLE_FEATURE_FLAGS` | Claude Code | Stops feature-flag fetching and leaves telemetry on |
| `CLAUDE_GATEWAY_LOG_FORMAT=json` | The Claude apps gateway | Writes operational log lines as JSON |

**The two auto mode values point in opposite directions.** The `0` matters because 2.1.319 removed a fallback: with telemetry or feature flags off, calls the server can't check are asked about or denied instead of going to the built-in classifier. Bedrock, Vertex and Foundry were unchanged. The `1` carries its own condition, which is that managed settings that set `CLAUDE_CODE_DISABLE_EXPERIMENTAL_BETAS` must also set the `1`.

**The feature-flag variable separates flags from telemetry.** With `CLAUDE_CODE_DISABLE_FEATURE_FLAGS`, Claude Code fetches no flags, each flag uses its built-in default, and telemetry is not turned off.

**The log variable belongs to the Claude apps gateway.** Its JSON lines contain `severity`, `time` and `message`, and it was added for log collectors that take the level from a field.